**Adding a second custom tool without loosening the first**

An agent in Claude Managed Agents has a refund tool that needs a person's approval, and you now want to add a lookup tool next to it. The update you send overwrites the entire `tools` list, so both definitions go in. If the refund tool's definition is copied with its name, description and schema but not its policy, it quietly returns to `always_allow`, the default. Repeat the policy beside `input_schema` to keep approvals in place:

```json
"permission_policy": { "type": "always_ask" }
```

The same holds for tools set to `auto`.